**Bedrock model IDs left in a Claude Platform on AWS configuration**

Organizations that move Claude Desktop from Amazon Bedrock to Claude Platform on AWS need to replace every Bedrock model ID in their configuration with a Claude API model ID like `claude-sonnet-5-5`. A leftover Bedrock ID is the thing to look for when the app's connection test fails with an HTTP 404 response that names the model.